**A 403 or "not available" repository in Claude Tag**

Claude Tag may answer in Slack that a GitHub repository returned a 403, isn't configured, or isn't available. A grant in Claude's settings doesn't settle this, because a separate repository selection comes ahead of the grant. Open the **GitHub** section of `claude.ai/admin-settings/source-control` and see whether the repository's owning organization is marked **Connected**. That status reflects the GitHub App installation, which has to cover the repository. GitHub Enterprise Server repositories are an exception, since the github.com install doesn't apply to them.